# Claude Code 2.1.32: a new model, memory and multi-agent work

Claude Code 2.1.32, released on February 5, 2026, combined a model launch with several changes to how sessions carried information and how agents were used. Some of these applied without any action, and one had to be switched on.

The release made Claude Opus 4.6 available in Claude Code. It also changed Claude Code so that Claude recorded and recalled memories automatically as it worked.

Two smaller changes cut down on setup that users would otherwise repeat. The first concerned additional directories, which are the directories passed with the `--add-dir` flag. Skills defined in `.claude/skills/` within such a directory started loading automatically. The second concerned resumed conversations. If the previous conversation had specified an `--agent` value, `--resume` re-used that value by default.

Agent teams were the feature that needed an explicit opt-in. They shipped as a research preview for multi-agent collaboration, in which several agents work together. The feature required an environment variable:

```bash
export CLAUDE_CODE_EXPERIMENTAL_AGENT_TEAMS=1
claude
```

The release described agent teams as token-intensive, so someone enabling the preview should plan for heavy token use.

A user upgrading to 2.1.32 therefore received automatic memories, skill loading from `--add-dir` directories and the carried-over `--agent` value as changed behavior, while agent teams depended on setting `CLAUDE_CODE_EXPERIMENTAL_AGENT_TEAMS=1`.